Claude Code versions before v2.1.211 saved `.claude/settings.local.json`, the personal project settings file, in the directory where you started Claude Code. A file left there can exist alongside the one at the git repository root, and its rules can still apply. Check it whenever a permission rule is missing from the root file. When both files set the same single-value key, such as `model`, the root file's value applies for most such keys.